**Q: Our dashboard ranks Claude models by TTFT and tokens per second. Is that enough to pick one for a latency-sensitive document extraction job?**

No. Time to first token (TTFT) measures the wait before a response starts, and output speed measures how fast tokens arrive after that. Neither tells you when the extraction is finished, because a faster model isn't automatically a faster task. Run each candidate on your eval, meaning a fixed set of your own tasks with graded results, and compare seconds per completed task. Put output tokens per task next to that figure. The token column shows when a quick model gave its speed back by writing far more than its rival did.